Someone who inherited a knitting pattern app is documenting its link reader: which models can run it, and how its data is handled.

The app uses the web fetch tool, which is available on every Claude model and eligible for zero data retention (ZDR). Restrictions apply to Covered Models. Website publishers might also retain request data, such as fetched URLs and request metadata, under their own policies.

The tool version matters. `web_fetch_20260209` and later versions use dynamic filtering, in which Claude writes and runs code to filter fetched content before it reaches the context window (available with Claude 4.6 and later models and Claude Mythos Preview). For that reason they are not eligible for Legacy ZDR or EFS ZDR by default. This Messages API tool definition turns dynamic filtering off:

```json
{
  "type": "web_fetch_20260318",
  "name": "web_fetch",
  "allowed_callers": ["direct"]
}
```